Writers at an animation studio use a storyboard-drafting agent, and a developer has wrapped it in a home-made watchdog that is meant to catch both overlong and silent model requests. A self-hosted Claude Managed Agents server already has a setting for each case.

`limits.model_call_timeout` (`CMA_LIMITS__MODEL_CALL_TIMEOUT`) bounds the whole call. After 20 minutes by default, the server cancels it, and time spent on retries counts toward those 20 minutes.

`limits.stream_idle_timeout` (`CMA_LIMITS__STREAM_IDLE_TIMEOUT`) measures silence. When the model's response has delivered nothing for 5 minutes by default, the server gives up that one attempt.

The developer changes the first setting to adjust the total time allowed, and the second to adjust how long a quiet response is tolerated. Both go in the server's YAML settings file and take effect after a restart.